**Volume versus quality of eval questions**

The volume-over-quality guideline in the Claude Cookbook recipe "Building evals" (March 3, 2024) concerns how many questions to put in an eval, which is a set of test prompts used to score Claude's outputs. It says that your preference should be for a higher volume of lower-quality questions over a very low volume of high-quality ones. The recipe frames this as holding in general, so it is a default preference and not an absolute rule.